A call can be blocked in Claude Code's auto mode even though the classifier that checks tool calls never judged it. Such an action is missing from the **Recently blocked** tab of `/permissions`, which rules out approving it from that tab. The sign is in the conversation: either a classifier error like `Auto mode could not evaluate this action`, or a dim row reading `Not run · auto mode's check had no usable answer`, whose complete message opens with `Ctrl+O`.